**Decision Guide: Matching LLM Routing Criteria to Your Support Situation**

Before Claude starts routing tickets, agree with the support team on clear success criteria, each backed by measurable benchmarks, thresholds, and goals. General measures such as routing accuracy, rerouting rate, customer satisfaction scores, and cost per ticket are useful for any router. The questions below point to criteria meant for LLM-based routing, a group that also includes consistency and edge case handling.

**Do your categories or ticket patterns change?** Track adaptation speed. Add new ticket types, time how long Claude needs to hit satisfactory accuracy on them (more than 90 percent is one example threshold), and aim for that to happen within 50 to 100 sample tickets.

**Do tickets arrive in several languages?** Track multilingual handling by measuring routing accuracy per language. The acceptable loss for non-primary languages is a drop of 5–10 percent at most.

**How evenly are different customer demographics served?** Bias mitigation answers this through regular audits of routing decisions. The aim is accuracy that differs by no more than 2–3 percent among all customer groups.

**Is minimizing tokens crucial?** Track prompt efficiency. Run tickets with different amounts of context and compare accuracy. With just a title and a short description, Claude should route at least 90 percent correctly to meet the benchmark.

**Does Claude explain its routing decisions?** Track the explainability score, which captures the quality and relevance of those explanations. Have human raters score them, for example from 1 to 5, and aim for a mean of 4 or higher.